The `sub` and `tenant` claims are the only parts of a Claude Tag identity token, the JWT used in Federated agent access, that say which organization it belongs to. Signature, issuer, audience and expiry cannot do that job: a single issuer, `https://identity.anthropic.com/agents`, serves all Claude Tag organizations, and AWS tokens from every organization carry the same audience. A token that passes those four checks may therefore come from someone else's organization. Every verifier, trust policy and attribute condition must check the subject or `tenant`.